A terminal tool built on Claude Managed Agents (beta) has to display the agent's words itself. The TypeScript SDK's session tool runner, which executes allowed custom tools, never surfaces them, so the printing code sits in the event loop that you maintain. It loops over the content blocks and writes the text ones to standard output:

```typescript
for (const block of event.content) {
  if (block.type === "text") process.stdout.write(block.text);
}
```

Run these lines for stream events whose `event.type` is `agent.message`.